Suppose a promotional credit is paying for a Claude Tag pilot in Slack, and an admin wants to know what each channel's usage amounts to at list price this month. The usage page won't help, since it reports covered usage as $0.00. The place to look is the Claude Tag analytics page, `claude.ai/analytics/claude-tag`. In its **Spend by channel** table, the **List price** column gives every channel's current-month list-price spend with the credit-covered usage counted in.